Questions put to Claude inside Claude Academy follow the same route as meaning-based searches: provided semantic search is available for the user's organization, the question goes to Google Cloud to be matched with relevant pages. Google Cloud is among Anthropic's service providers, and the list of them is at trust.anthropic.com/subprocessors. Two entry points behave this way, the search box and the Ask Claude button in the page's corner.